One reply in a language-tutoring app looked wrong, and the developer wants to report that exact call to Anthropic. His Java logs hold only timestamps and prompt text, which makes the request hard to point to.

The identifier he needs is the `request-id` response header. The Anthropic Java SDK exposes it on raw responses, which he gets by adding `withRawResponse()` before `create`. The call then returns an `HttpResponseFor<Message>`, a class in `com.anthropic.core.http`, and its `requestId()` method returns an `Optional<String>`.

```java
import com.anthropic.core.http.HttpResponseFor;
import com.anthropic.models.messages.Message;
import java.util.Optional;

HttpResponseFor<Message> message = client.messages().withRawResponse().create(params);

Optional<String> requestId = message.requestId();
```

Here `client` is an `AnthropicClient` and `params` is the lesson request. He logs the value with each call and includes this ID whenever he reports a request to Anthropic.